**Q: I'm new to design work and I do most of my brainstorming in Claude. A friend told me there's a way to hook Claude up to Mobbin so I can explore interface ideas. Did I understand that correctly?**

Yes, your friend is right. The Claude marketplace lists a Mobbin connector, an integration that links Claude with Mobbin, a platform of design references for mobile apps, web apps and websites. The listing states the purpose this way: "Connect Mobbin with Claude to better research and explore UI & UX design ideas." UI stands for user interface and UX for user experience. The listing page has an "Add to Claude" link, and it shows that the connector provides three search tools.